**What to tell someone whose link attempt came back denied**

In the linked billing beta of Claude Platform OAuth, an app shouldn't assume that a person turned down the link. After ruling out its own misconfiguration, the app says only that linking didn't complete, then has the person verify their signed-in Claude account and the role they hold in the target organization. The caution is needed because a cancelled approval, an empty organization list and an app setup problem all yield `access_denied` with one shared `error_description`: `the user declined the request`.